`operations/.claude/settings.local.json` is the local settings file that personalizes Anthropic's Operations plugin from anthropics/knowledge-work-plugins. The user creates it, and the README's template has six keys:

```json
{
  "company": "Your Company",
  "team": "Operations",
  "reportingCadence": "weekly",
  "approvalChain": ["Manager", "Director", "VP"],
  "complianceFrameworks": ["SOC 2", "ISO 27001"],
  "fiscalYearStart": "January"
}
```

If this information is not configured, the plugin asks for it interactively.